Safety, fairness, and educational value are the three areas in which classroom AI has to follow strict guidelines, and it must also be robust, because K-12 students "naturally explore and push boundaries." Asked by Anthropic about the core difficulty of K-12 moderation, MagicSchool's Staff Data Scientist for AI Trust, Safety, and Quality, Chris Rohlfs, gave this answer about the AI his company supplies under guidelines it sets itself.